When should old tool calls be cleared from a long session? The developer of a Java podcast-research bot wants that to happen once the input reaches a chosen number of tokens, and looks for a one-line numeric setter on the edit builder. Autocomplete offers none.

The feature is context editing, a beta part of the Claude API used in the Java SDK through `client.beta().messages()` and `.contextManagement(BetaContextManagementConfig.builder()...)`. An edit strategy, such as `BetaClearToolUses20250919Edit`, has a trigger, and that trigger is its own type: `BetaInputTokensTrigger`. The edit builder has no `.inputTokensTrigger(N)` shortcut.

The work therefore takes two steps. The bot first builds a `BetaInputTokensTrigger`, then passes the finished object to the edit's builder. The precise setter names on both classes can be listed with `javap`, which is more reliable than guessing them.